**Since `applyDocumentTheme` sets `color-scheme` anyway, I can delete the meta tag from my MCP App, right?**

Keep it. The `applyDocumentTheme` helper from `@modelcontextprotocol/ext-apps` does set the root `color-scheme`, but only at runtime, once your script executes. The browser's first paint comes before that. Without a declared scheme at that moment, the iframe that Claude renders your widget in can briefly get the browser's opaque backdrop, which users see as a flash.

```html
<meta name="color-scheme" content="light dark" />
```

With this tag in the document head, the first paint is covered and the flash is prevented. `applyDocumentTheme` then takes over and applies the `"light"` or `"dark"` theme that the host reports. The two work together, each covering a different moment.